**`user` and `claude_project_id` on `claude_projects` sessions**

`user` on a `claude_projects` remote session names the project's owner, `agent_id` is `null`, and `claude_project_id` holds the project ID. In the Claude Compliance API (Claude Enterprise), a new-projects-experience conversation and each thread run as one or more of these sessions. A thread on a user's machine can also be returned as a local session, with no field linking the two. Apart from such threads, sessions that a project's session starts for a user are neither returned by `project_ids[]` nor counted in `chats_count`.